A marina's berth-booking service gets a steady trickle of junk sign-in attempts, and its outbound logs show the server fetching public keys from whatever address each token names. The developer had put the signature check first, assuming everything else should wait until the token was proven genuine.

The service accepts workload authorization grants: short-lived JWTs that Anthropic sends so agents in Claude Managed Agents can get an access token for an MCP server. The feature is in beta and available by request. For these grants, the issuer comparison precedes any download. The authorization server checks that the `iss` claim exactly matches a customer issuer it stored earlier, meaning the Anthropic URL that identifies the customer's organization. Signing keys are fetched only after that match. A grant naming an unknown issuer gets a standard OAuth error, and the server makes no key request for it.